The agent map is a feature that the Claude Code VS Code extension gained in version 2.1.269. It opens from a footer pill labeled "N agents" and shows the session's sub-agents. Each agent has its own card, there is a Stop agent action, and the transcripts are read-only. In the same release, Focus view in VS Code began showing live progress rows for running subagents beneath the tool-call groups.